New Claude Code worktrees come without `.env`, `.env.local` and other untracked files, since each one is a fresh checkout of the repository. Claude Code can carry such files over at creation time if you list patterns for them using `.gitignore` syntax. Two conditions must both hold for a copy: the file fits a pattern, and git ignores it. Tracked files therefore stay out of the copying. The patterns go in a file named `.worktreeinclude` at the project root.